The effort parameter, which tunes intelligence against token spend, is the main remedy when Claude Opus 4.8 reasons shallowly. If complex problems get thin reasoning, raise effort to `high` or `xhigh` instead of prompting around the issue. Hard workloads that under-think at `medium` call for the same first step of raising effort. Prompting for the behavior directly is available when finer control is needed.